**Stalled hooks and malformed JSON in Claude Code**

A Claude Code command hook may print ordinary text to stdout without being marked as failed. Malformed JSON is different: output that won't parse, or that parses but breaks the schema, counts as a failure. Running until the limit set by the `timeout` field counts as well, though `PreToolUse` timeouts behave differently for people using Code Mode. To make a stalled or malformed hook stop the action, set `onFailure` to `"block"`; this needs v2.1.295, or v2.1.328 for `mcp_tool` hooks.